`invalid_scope` appears in the logs of an escape-room puzzle designer each time a venue owner starts connecting a Claude organization to pay for usage. The developer checks the scope string for typos and finds none.

In Linked billing, a beta Claude API feature, the back end sends a pushed authorization request to `auth.claude.com` naming the scopes it wants. Two situations worth checking produce this refusal:

* **The OAuth app doesn't have the scope.** Asking for `billing:attribution offline_access` while **Offline access** is off on the app's **Permissions** tab is an example, since that setting is what lets the app ask for `offline_access`.
* **The scopes changed moments ago.** For a few minutes after the change, before it reaches `auth.claude.com`, the request is still refused.

For the first, turn the scope on in the Claude Console. For the second, wait and send the request again.